**Q: I manage developer laptops, and we handle URL scheme registrations ourselves. Claude Code adds a `claude-cli://` handler. What's it for, and can we stop it?**

The `claude-cli://` protocol handler supports deep links, which let external tools open a Claude Code session with a pre-filled prompt. Claude Code registers the handler with the operating system unless told otherwise.

To prevent that, use the `disableDeepLinkRegistration` setting:

```json
{
  "disableDeepLinkRegistration": "disable"
}
```

Your situation is the one it exists for: environments where protocol handler registration is restricted or managed separately. The key is valid in any Claude Code settings file, including the managed settings that your organization deploys.